**`autoMemoryEnabled` and the `/memory` toggle in Claude Code**

`autoMemoryEnabled` is the setting that Claude Code saves when you use the auto memory toggle. Auto memory is the set of notes Claude writes for itself across sessions. Open the toggle from a session with:

```text
/memory
```

The value is written to your user settings at `~/.claude/settings.json`. Local sessions have auto memory on by default, while a session in a self-hosted environment has it off by default, except for Claude Tag sessions. In background sessions and sessions started by another Claude Code session, the toggle can only turn auto memory off.